Setting `cache_control` on the final block of every Claude API request suits a growing conversation, provided each turn adds fewer than 20 blocks. Earlier content never changes, so the prompt cache's backward search, the lookback, finds the prior write. Suppose turn 1 has 10 blocks and writes an entry at block 10. Turn 2 has 15 blocks with its breakpoint on block 15. The system finds no entry at 15, walks back to a hit at block 10, processes only blocks 11 through 15 fresh, and writes a new entry at block 15.